The `supplier-quote-request` skill, part of the Claude for Manufacturing plugin in the `anthropics/claude-plugins-official` repository, builds the RFQ package that asks suppliers to quote a part. It has Claude compare the drawing revision in the document library with the revision in the plant's ERP item master. A mismatch is a hard stop, which the skill calls "the failure mode this skill exists to prevent." Having no drawing at all is handled differently: for a commodity or catalogue item, Claude switches to a specification-based request rather than blocking.